A film festival's programming assistant works with a synopsis writer, a schedule checker held at one approved revision, and itself. The developer wrote a conversion step that forces all three into one format, and it has no sensible way to name the assistant itself.

The conversion is unnecessary. In Claude Managed Agents (beta), a `predefined_agents` list, which sits under enabled `subagents` or `workflows` in a `multiagent_20261001` config, accepts three entry forms, and one list can mix them:

```json
"predefined_agents": [
  "agent_abc123",
  { "type": "agent", "id": "agent_def456", "version": 4 },
  { "type": "self" }
]
```

The bare string ID suits the synopsis writer. The `agent` object suits the schedule checker because it can carry a `version`; that field is optional, so `{"type": "agent", "id": "agent_def456"}` is valid too. `{"type": "self"}` is the third form and needs no ID.